**Worked example: sorting two workloads into Claude multimodel patterns**

Applications on Claude Platform that combine a frontier model with a cheaper one commonly follow one of two patterns: an executor that escalates hard decisions to an advisor, or an orchestrator that delegates bulk work to lower-cost workers. One way to tell them apart is to ask what travels between the models.

**Workload A.** A research tool must summarize three hundred articles and merge the summaries into one report.

What travels here is volume. The summaries are numerous and similar to one another, which makes them bulk work. An orchestrator model farms them out to lower-cost worker models. This is the orchestrator-worker pattern, and Claude Haiku 5.5 is a candidate for the workers because subagent tasks and high-volume processing are among its example use cases.

**Workload B.** A coding agent fixes bugs one at a time. Most fixes are straightforward, but now and then the agent must choose between two competing designs.

What travels here is a decision. One model, the executor, does the work of the task, and when a choice proves hard it escalates that choice to a second model, the advisor. This is the executor-advisor pattern. Bug fixes are an example use case for Claude Sonnet 5.6, so it is a reasonable executor to test.

**Summary of the contrast.** In Workload A, bulk work is handed down to workers. In Workload B, hard decisions are sent up to an advisor. Test either design with your actual prompts and data.